# Decision guide: choosing a vault credential type in Claude Managed Agents

Claude Managed Agents keeps credentials in vaults, where Anthropic manages them for you. A vault accepts MCP credentials (`mcp_oauth` and `static_bearer`) and environment variables (`environment_variable`). The choice follows from how the agent reaches the service.

**Does the agent reach it through an MCP (Model Context Protocol) server?** Use an MCP credential. If the server authenticates with OAuth, `mcp_oauth` has the benefit that its tokens are refreshed automatically through the standard OAuth 2.0 `refresh_token` grant. Do not store a service's REST key here on the assumption that it carries over. A Notion integration token with the `ntn_` prefix, for instance, is good for Notion's REST API but fails as a vault credential for Notion's MCP server.

**Does a program in the sandbox read its secret from an environment variable?** Use `environment_variable`. It suits command-line tools, SDKs and direct `curl` calls made from the `bash` tool. Set `secret_name` to the name of the variable that the program expects. This type is not yet supported on self-hosted sandboxes.

**Does that program send the secret unchanged?** This is the condition on the previous answer. Code in the sandbox only ever sees an opaque placeholder, and the real value is swapped into the outbound request at egress, as the request leaves the sandbox. The approach therefore works as long as the client puts the secret verbatim into the request.

When neither category fits, a custom tool is the alternative: your own application holds the credential, runs the call and returns the result to the session.